Commit signing by the git that runs in lifecycle hooks does not happen unless this flag is used, following a change in Claude Code 2.1.283:

```
--configure-git
```

That same git passes over a repository's Git LFS `pre-push` hook and disregards a system `core.hooksPath` that is writable. Where git is Anthropic-managed, Anthropic's git route is always verified by the runner's own git. These behaviors belong to the self-hosted runner.